Five topics belong in the README of a Claude Code plugin: overview, features, installation, prerequisites and usage. Further content depends on the components. Required environment variables are documented when the plugin uses MCP (Model Context Protocol), hook activation is explained when it has hooks, and configuration templates are supplied for settings. Claude is told to check all of this in Phase 8 of `/plugin-dev:create-plugin`, a command in Anthropic's plugin-dev plugin.